**Q: I'm an illustrator and I keep going back and forth about whether to use AI at all. Does Anthropic have any training aimed at people like me rather than developers?**

Yes. Claude Academy offers a course called "AI Fluency for Creative Work," and it is built for creators. The course introduces analytical tools that you apply to your own creative practice, so that your choices about AI are informed and intentional. It does not assume that you will end up using AI. You start from no AI use, work through the tools, and then decide whether AI belongs in your practice and, if it does, how.